**Q: We've followed Anthropic's patterns for Claude Code in large codebases and still have quirks they don't cover. What now?**

Anthropic anticipates that situation. Its May 14, 2026 article "How Claude Code works in large codebases" says the patterns it describes have worked across many of its customers, and that any remaining complexity requires judgment specific to your codebase, tooling and organization. For that remaining part, the article points to Anthropic's Applied AI team, which works directly with engineering teams to translate the patterns into an organization's specific requirements. The published guidance assumes a conventional setup, with Git, standard directory structures and engineers as the primary contributors.